**Inference hooks shows `enabled: false` and nobody on my team turned it off. What happened?**

Check `circuit_breaker_tripped` in the same object, the `inference_hooks_configuration` value from the Compliance API's `GET /v1/compliance/organizations/{organization_id}/settings`. It is true when repeated endpoint failures have paused calls to your endpoint, and `enabled` reads false for as long as the breaker is tripped.

During that time, each prompt that would have been inspected is handled as one that got no verdict. The `fail_mode` field says whether such a request is allowed (`fail_open`) or blocked (`fail_closed`), though nothing is blocked while `shadow_mode` is true.

Also note that `enabled` only says whether your endpoint is asked for verdicts. Prompts are inspected only while `validate_prompts` is true as well.